Release checklists for a mobile banking app already sit beside the code in GitHub, yet the release engineer keeps copying them into the agent's prompt by hand.

Skills in Claude Managed Agents (beta, header `managed-agents-2026-04-01`) are reusable, filesystem-based expertise, and they reach an agent by two routes. One is attaching them through the agent's `skills` array (`Skills` in C# and Go). The other is loading them from a GitHub repository mounted on the session.

The second route fits here. Each checklist placed at `.claude/skills/<skill-name>/SKILL.md` is discovered at session start with no upload, provided the session runs in a cloud sandbox and the agent's `read` tool is enabled. Anyone who can commit to the repository can change these instructions, so only trusted repositories should be mounted.

Amazon Bedrock differs: agents there get skills from folders, without the Skills API or a GitHub repository.